**Q: I wrote a hookify rule with `pattern: log` to catch logging calls, and now it goes off on all sorts of unrelated edits. What did I do wrong?**

The pattern is too broad, which is one of the common pitfalls named in the writing-hookify-rules skill of the hookify plugin (anthropics/claude-plugins-official). A rule's `pattern` is a regex, and those three letters also appear inside other words:

```yaml
pattern: log    # Matches "log", "login", "dialog", "catalog"
```

The skill recommends this tighter version:

```yaml
pattern: console\.log\(|logger\.
```

Here `|` means OR, so the rule matches either "console.log(" or "logger.". The backslashes make the dots and the parenthesis literal characters instead of regex syntax.